A user who asks "do we have a style guide" or "where are our brand docs" is making a request that Tribe AI's Brand Voice plugin assigns to a specific skill. The same goes for "find brand assets", "audit brand content", "discover brand voice", "find our style guide" and "discover brand materials". All of these phrases appear in the description of the discover-brand skill as cases when it should be used.